**Anthropic's privacy statement and the Privacy Center**

Anthropic, the company behind Claude, addresses privacy in the Claude Help Center at support.claude.com with a short article titled "Where can I learn more about Anthropic's Privacy practices?" The article makes one statement and gives one referral.

The statement concerns Anthropic's stance. Anthropic says that it respects the privacy of everyone who engages with its products. The wording is broad in two ways: it refers to everyone rather than to a particular group of users, and it refers to Anthropic's products in general rather than to a single named product.

The referral concerns where further information is found. Anthropic directs anyone who wants to know more about its privacy practices to its Privacy Center. The Help Center article does not describe those practices itself.

These two parts answer different questions. A reader who asks what Anthropic says about user privacy has an answer in the Help Center statement about respecting the privacy of everyone who engages with its products. A reader who asks where to learn more about Anthropic's privacy practices should visit the Privacy Center.